**How do I recognize a connector request that somebody has already answered, and what do I learn about the answer?**

Look at the entry's `status` in the List Connector Request Requesters response from the Claude API. It is `pending` until a decision is made and then becomes `approved` or `denied`. A decided entry, such as one with `"status": "approved"`, comes with `resolution_id` (the decision's ID, prefixed `rsln_`), `resolved_at` (when it was decided) and `resolved_by` (who decided). All three fields are nullable, so guard for null.

Entries answered by the same decision share a `resolution_id`, and the `resolution_ids[]` filter lists the members that decision answered. This beta endpoint needs `anthropic-beta: ce-connectors-2026-09-16` and a Claude Enterprise organization without HIPAA readiness enabled.